**The bar in `/usage` is hard to see on my background, and I'd like "You" and "Claude" in different colors. Can Claude Code do that?**

A custom theme handles both. The usage meter in the `/usage` view has two color tokens: `rate_limit_fill` for the filled portion and `rate_limit_empty` for the unfilled portion. For the speaker labels, `briefLabelYou` colors the `You` label on your messages, and `briefLabelClaude` colors the `Claude` label on assistant messages. Add them under `overrides` in a JSON file in `~/.claude/themes/`, then pick the theme in `/theme`:

```json
{
  "base": "dark",
  "overrides": {
    "rate_limit_fill": "#38bdf8",
    "rate_limit_empty": "#334155",
    "briefLabelYou": "#50fa7b",
    "briefLabelClaude": "#bd93f9"
  }
}
```

Copy the names exactly, as unknown tokens are ignored.